To get a P&L (profit and loss report) out of a ledger as a CSV file, a QuickBooks user goes to Reports → Profit & Loss → Export. Someone on Xero or Zoho Books follows Reports → Profit and Loss → Export instead. These menu paths come from the CSV fallback in the tax-season-organizer skill of Anthropic's small-business plugin, the procedure in which Claude asks the user to export data by hand because a connector is unavailable.